With `read:compliance_review_cases`, a Console Admin API key on Claude Platform can list and read Safety Cases and Safety Notices through the beta Safety Cases API. Its counterpart, `write:compliance_review_cases`, allows the key to respond to a Safety Case. The records that the read scope returns have a limit worth knowing: neither a Safety Case nor a Safety Notice ever holds a message's prompt or response. A caller who needs to read a flagged message gets an access token for that.